The Terraform plan is what you review before each apply of the setup file for Enterprise Frontier Safeguards (beta) customer-owned storage on Amazon S3. Read it before you type `yes`, on the first apply and on every later one. The first plan has an added rule: if it shows anything to destroy, stop. The file and the commands that apply it come from the Claude Console's **Connect storage** dialog.